**One Admin API key for every organization under a parent**

Where you create a new Admin API key determines its reach. A key newly made in claude.ai or the Claude Console covers a single organization, though keys that already existed lose no access. For a key that spans all of a parent's organizations, create it at admin.claude.com. That option opens once the parent organization includes a Claude Enterprise organization and is enrolled in Centralized Management, which left beta on December 8, 2026.